A tool runner that compacted at 30,000 tokens on the 0.x `anthropic` Python SDK cannot keep that number on 1.x. Client-side `compaction_control` is gone, and server-side compaction (beta `compact-2026-01-12`) has an API minimum of 50,000, so the migrated setting goes up to 50,000. Thresholds at or above the minimum transfer unchanged. Either way, the old `context_token_threshold` ends up as the `input_tokens` trigger value of the `compact_20260112` edit.

```python
# was: compaction_control={"enabled": True, "context_token_threshold": 30_000}
runner = client.beta.messages.tool_runner(
    ...,
    betas=["compact-2026-01-12"],
    context_management={"edits": [{"type": "compact_20260112", "trigger": {"type": "input_tokens", "value": 50_000}}]},
)
```